Guiding the output of Claude Sonnet 5.6 is done with the prompt, since sampling settings have to come out of the request. How strictly the Claude API enforces this depends on the API version. Before `2026-10-21`, a 400 error follows only a non-default value or the combination of `temperature` with `top_p`. Outside those earlier versions, presence alone triggers it, default value or not. When migrating from Claude Sonnet 4.6, Sonnet 4.5, Sonnet 4 or Haiku 4.5, remove `temperature`, `top_p` and `top_k`.